The `messages` array of a Claude Messages API request that returns a tool result holds the conversation so far, in order. First comes the original user message, then the assistant message with its `text` and `tool_use` (tool call) blocks, then a user message with the `tool_result` (tool output) block. The request body also repeats the same `tools` array that the first request sent. This JSON fragment shows the order:

```json
"messages": [
  {"role": "user", "content": "What is the weather in Paris?"},
  {"role": "assistant", "content": [
    {"type": "text", "text": "Let me check the weather."},
    {"type": "tool_use", "id": "toolu_abc123", "name": "get_weather", "input": {"location": "Paris"}}
  ]},
  {"role": "user", "content": [
    {"type": "tool_result", "tool_use_id": "toolu_abc123", "content": "72°F and sunny"}
  ]}
]
```